**Can I take the spending limit off a Claude Managed Agents session for one big task and put it back afterward?**

You can't put it back. In Claude Managed Agents (beta), removing a session's budget with `"budget": null` is a one-way change. An update carrying a non-null `budget` is accepted only on a session that has a budget at that moment. This rules out re-adding a budget after you removed it, and it also rules out adding one to a session that was created without a budget. For temporary headroom, keep the budget and replace its cap with a higher `max_list_cost`. You can lower the cap again later, provided the new value stays strictly greater than the list cost that the session has consumed.